**Parsing responses with a fixed set of Slack settings**

A response parser for Claude's Slack configuration can count on the same six keys every time, however few the request contained. Those keys cover whether Claude is on (`enabled`), standing guidance (`instructions`), the default model (`model`), where sessions run (`environment_id`), guest behavior (`guest_policy`) and participation (`reply_mode`). Each is optional on the request side of the Claude Tag API (beta, Claude Enterprise only). For a change without code, an organization owner opens claude.ai/admin-settings/claude-tag, reached through **Organization settings > Claude Tag**.